Get Invite (`GET /v1/organizations/invites/{invite_id}`), a beta organization endpoint in the Claude API, has an example 200 response with ten top-level fields. They are `id`, `accepted_at`, `created_by`, `email`, `expires_at`, `invited_at`, `rbac_group_ids`, `role`, `status` and `type`. Together they form the JSON object that describes the retrieved organization invite in that example.